**Listing every organization webhook endpoint in one request**

An organization can hold up to 32 organization webhook endpoints, but a list returns at most 20 by default. One request can cover them all if you raise `limit`, which accepts up to 100. The alternative is paging: whenever a response shows `has_more` as `true`, repeat the request with `after_id` set to that response's `last_id`. Both approaches use the Admin API request `GET /v1/organizations/webhooks`, in beta on the Claude API.